A bug in a language-exchange app opens a new live feed of the agent's session on every screen change and leaves the old feeds open. After some minutes of use, new feeds fail with a `429` error.

The self-hosted Claude Managed Agents server behind the app is enforcing `limits.max_streams_per_session` (`CMA_LIMITS__MAX_STREAMS_PER_SESSION`). It sets how many event streams clients can have open for one session, and the default is `64`. Streams on the session's threads count toward the same total as streams on the session itself. Each server keeps its own count. Once the limit is reached, opening one more stream returns the `429`.

Here the better repair is for the app to close streams that it no longer reads. A product that really needs more viewers per session can raise the number in the server's settings file, or set `0` for no limit.